# Troubleshooting: a tool call never finishes after `canUseTool` returns

**Applies to:** the TypeScript Agent SDK with Claude Code v2.1.199 or later.

**Symptom.** The agent requests a tool, your permission callback runs and returns, and the call stays blocked with no timeout.

**Likely cause.** The callback returned `null` without having answered the request some other way. The signature permits it:

```typescript
(toolName: string, input: Record<string, unknown>, options) =>
  Promise<PermissionResult | null>
```

`null` does not mean "no opinion" or "use the default". Claude Code sends a `control_request` and waits for a matching `control_response`. A returned `PermissionResult` is written back by the SDK as that response. A returned `null` tells the SDK that the response has already gone out over your application's own channel, so the SDK writes nothing. If nothing was sent, no reply ever arrives, and permission prompts do not time out.

**Fix when the SDK should deliver the answer.** Return a real result on every code path:

```typescript
// Wrong: blocks indefinitely
if (!approved) return null;

// Right
if (!approved) return { behavior: "deny", message: "Not approved" };
return { behavior: "allow" };
```

**Fix when your application delivers the answer.** Check which identifier the outgoing `control_response` carries. The callback's options always include `signal`, `toolUseID` and `requestId`, and the two IDs are easy to confuse. `toolUseID` identifies the tool call within the assistant message. `requestId` is the `request_id` of the `control_request` envelope, and it is the value that a response sent outside the SDK, such as a signed HTTP POST, has to echo for the Claude Code process to pair reply with request.

Both `requestId` and the `null` return need Claude Code v2.1.199 or later.